# Comparing the timestamps on an Anthropic telemetry destination

Items from the Anthropic Terraform provider's `anthropic_telemetry_destinations` data source carry timestamps that track separate things. `updated_at` follows configuration and state, while the fields under `delivery_health.traces` follow the most recent results of span deliveries.

| Field | What it records | When it is null |
|---|---|---|
| `updated_at` | Last change to the destination's configuration or state | Not described as nullable |
| `last_success_at` | Most recent successful delivery | No delivery has succeeded yet |
| `last_error_at` | The failure that `last_error` describes | Until a delivery first fails |

The `last_error` message itself is likewise null if no delivery has failed yet.

Delivery activity does not move `updated_at`, since changes to `delivery_health` are excluded from it. Other events affect it as follows:

| Event | Does `updated_at` change? |
|---|---|
| An update sets a header value, even to the same value as before | Always |
| A single workspace is added to or removed from the destination's list | No |
| An update changes the workspace list | Yes |

Header values can't be read back to check such an update. They are write-only, and `header_names` returns only the names of the registered request headers.

State is the other thing that `updated_at` tracks. A destination's `state` says whether it receives deliveries, and Terraform does not change it. After the API disables a destination, the Console or the API can enable it again. Running `terraform apply -replace` also yields an enabled destination, but it deletes the old one first, and export stops if the API refuses the replacement.